**MCP servers switched off for an organization**

An organization's admin can turn off MCP (Model Context Protocol) servers in the Console. While they are off, a request to the beta Claude Messages API (`POST /v1/messages`) is not allowed to use the `mcp_servers` parameter. A call that tries receives HTTP status 403, and the code in `error.details.error_code` is `organization_mcp_servers_disabled`.